Fatima, a technical writer, has exactly one thing she wants to hand to colleagues who use Claude Code: a skill that checks headings against the house style. She has no agents, hooks or MCP servers, and she worries that one skill is too little to package.

It is enough. A Claude Code plugin, which is a directory that Claude Code loads as one unit, can contain any mix of components, including skills, agents, hooks and MCP servers. None of those component types is required. A plugin whose only component is a single skill is a valid plugin and is the smallest example that shows the layout. Fatima can put her skill under `skills/`, name the plugin in its `plugin.json` manifest, and leave out the component directories she has no use for.